The Auto Receptionists endpoints of Zoom Phone have granular OAuth scopes that exist only with an `:admin` or `:master` suffix, per the scopes reference in the Zoom plugin for Claude (anthropics/knowledge-work-plugins). The `:admin` forms of the core operations are shown here, and each has a matching `:master` form:

```
Get an auto receptionist                 phone:read:auto_receptionist:admin
List auto receptionists                  phone:read:list_auto_receptionists:admin
Add an auto receptionist                 phone:write:auto_receptionist:admin
Update an auto receptionist              phone:update:auto_receptionist:admin
Delete a non-primary auto receptionist   phone:delete:auto_receptionist:admin
```